**Fallback middleware: two conflicts with Resumable Messages**

Fallback middleware in the Claude SDK conflicts with the Resumable Messages beta in two ways. It returns an error for any request that enables the feature, and automatic resuming doesn't work with it. The alternative is server-side fallback, in the places where that is available. Server-side fallback has a limit of its own when the SDK resumes automatically: the first request of a turn is the only one that can fall back on the server.